A coding agent that migrates legacy codebases opens file after file. By mid-task, most of its prompt consists of source files it read, understood and finished with long ago.

Tool result clearing is designed for this shape of work. It is a context editing strategy on the Claude API, named `clear_tool_uses_20250919`, and it clears tool results when the conversation context grows beyond a threshold the developer configures. It is best for agentic workflows with heavy tool use, since older results such as file contents or search results are no longer needed once Claude has processed them.

Context editing is in beta. With the Python SDK, the developer adds two arguments to `client.beta.messages.create`:

```python
betas=["context-management-2025-06-27"],
context_management={"edits": [{"type": "clear_tool_uses_20250919"}]},
```

When only the type is given, as here, the strategy's other configuration options use their default values.